**I installed the iMessage plugin for Claude Code and my texts aren't getting through. Is there a built-in way to see what's wrong?**

Yes. The iMessage plugin (`imessage@claude-plugins-official`, in Anthropic's claude-plugins-official GitHub repository) includes a skill called `/imessage:configure`. It checks the setup of the iMessage channel, which is the link that carries your texts to the Claude Code assistant, and it reviews the access policy that decides who can get through.

Your problem is one of the cases it was written for. The skill is meant for when a user asks to configure iMessage, asks "how do I set this up" or "who can reach me," or wants to know why texts aren't reaching the assistant. Run it inside a Claude Code session:

```
/imessage:configure
```